**Since `web_fetch` runs outside my container, adding a docs site for it shouldn't change what the agent's sandbox can connect to, right? This is Claude Managed Agents with `limited` networking.**

It does change it. The environment has one `allowed_hosts` list, and under `limited` networking that list serves both the sandbox and the two web tools, `web_search` and `web_fetch`. A host entered for the tools' sake is open to the sandbox as well:

```json
{
  "networking": {
    "type": "limited",
    "allowed_hosts": ["docs.example.com"]
  }
}
```

Here `web_fetch` can retrieve pages from `docs.example.com`, and the sandbox has access to that host too. Judge each entry on both effects before adding it. For a job with no need for the web, turn the tools off with `enabled: false` instead of adding hosts for them.